**One error and no list of findings**

Rafael entered the repository for his garden-planning plugin, selected **Validate**, and expected an itemized report. The form shows only a single message, **Couldn’t validate that repository**, with nothing beneath it. He wonders whether an empty list means that the plugin has just one small issue.

It means that the check never got as far as a report. In the Claude plugin directory's developer portal at claude.ai/directory/manage, some problems with the repository stop validation before a report exists. The submission form then shows one error, such as the one Rafael sees, and no findings.

To track down the cause, he opens the Claude plugin pre-submission checklist, whose tables list what validation and the scan check, and looks for the checks marked "Validation stops". After fixing the repository problem, he runs validation again.